**Enforcement versus convenience for Claude Code provider restrictions**

Server-managed settings apply only to Claude Code sessions that fetch the organization's settings, so a provider restriction that lives nowhere else never reaches the remaining sessions. That arrangement is still useful for machines outside the reach of device management, but an administrator shouldn't count on it to enforce anything. For managed machines, add the provider list to the managed source where the rest of the policy already lives. The key that holds this list is `allowedProviders`, which requires Claude Code v2.1.285 or later.